A freelance researcher wants Claude Desktop to work with a tool she already uses, and she would prefer something ready-made that Anthropic has looked over.

The extension directory in Claude Desktop suits her. It lists desktop extensions, which are single-click packages of local MCP (Model Context Protocol) servers, and its tools are Anthropic-reviewed. She installs one like this:

1. Open Settings > Extensions in Claude Desktop.
2. Click "Browse extensions" to open the directory, and click a tool that she wants.
3. Click "Install" on that extension.
4. Fill in any required settings, such as an API key, in the interface provided.

No further step is needed after that. The extension is automatically available in her conversations.